**Q: Our test suite sends borderline prompts to the Claude API on purpose, and plenty get declined immediately. Should I budget for those calls?**

That depends on whether Claude wrote anything first. On June 2, 2026, the Claude API stopped billing any request that returned `stop_reason: "refusal"` (the value marking a declined request) without Claude having generated output. The Claude Fable 5 launch on June 9, 2026 repeated the rule for that model: a request refused before any output is generated is not billed.

The condition is zero output. Claude Fable 5 launched with safety classifiers that also ran during response generation, so don't count a refusal as free if output had already been produced when it arrived.